Ambiguous tickets can still be mislabeled even when the prompt includes relevant retrieved examples (retrieval-augmented generation, or RAG). Telling "I have a question about my bill" apart from "This charge seems wrong," for instance, depends on intent and tone. Having Claude reason explicitly in a `<scratchpad>` section before giving its label cleared up most, though not all, of such edge cases in an insurance ticket classifier. That technique is chain-of-thought reasoning, and the result was reported in "Classification with Claude," the Claude Cookbook guide of May 19, 2024, whose Python code uses the model `claude-haiku-5-5`.